**I like the idea of Dreams but want to own the pipeline. Is there a reference to build from?**

*I'd rather write the prompts myself and decide how each transcript gets handled.*

The Claude Cookbook has a recipe for that, "Dreaming with a dynamic workflow," at https://platform.claude.com/cookbook/managed-agents-cma-dreaming-with-a-dynamic-workflow. It shows how to build your own dream with prompts and models you choose. You also determine when it runs, which transcripts it reads, and what it does with them.

Compare that with built-in Dreams in Claude Managed Agents, a research-preview feature that turns a memory store and 1 to 100 sessions into a reorganized store. There you pick the inputs and a supported model and can add high-level `instructions`. Use the recipe when you need more control than those options give.